Podcast editors use a chat assistant that sends episodes off for transcription and keeps talking while the job runs. Its maintainer wants a single handler for a recurring 400 from the Claude Messages API, `` `tool_result` blocks must come before other content ``, and finds that one repair routine fixes only some of the failures.

The error means that content such as text or an image precedes a late result, the `tool_result` that an async tool call receives after its earlier running result. The right fix depends on where that content sits, so the handler needs two branches:

* **In the same `user` message as the late result:** move that message's `tool_result` blocks ahead of the content.
* **In its own `user` message right before the late result:** move the content after the results, or drop it.

The second branch exists because the API merges consecutive `user` messages, which makes the earlier message count too.